Four platforms share a narrower listing for Anthropic SDK tracing, the feature that emits OpenTelemetry spans for SDK requests. They are Microsoft Foundry, Claude Models on Google Cloud (Google managed), Amazon Bedrock, and Amazon Bedrock (bedrock-runtime). For each, the Messages API is Available with all models, and Managed Agents does not appear. Managed Agents is listed instead on the Claude API, Claude Platform on AWS, and Claude Models on Google Cloud (Anthropic managed).